The comps-analysis skill, part of the market-researcher plugin in Anthropic's financial-services GitHub repository, teaches Claude to build comparable company analyses in Excel. Its list of common ratio formulas includes three margins, and all three use revenue as the denominator:

```excel
Gross Margin = Gross Profit / Revenue
EBITDA Margin = EBITDA / Revenue
FCF Margin = Free Cash Flow / Revenue
```

Only the numerator changes from one margin to the next: gross profit, EBITDA (earnings before interest, taxes, depreciation and amortization), or free cash flow (FCF).